**We run a lot of Zoom webinars, and I was wondering whether the WebSocket feed has anything for them or whether it's all meetings and recordings.**

Webinars have their own group. The Zoom plugin, a partner-built Claude plugin in Anthropic's knowledge-work-plugins repository, includes a WebSockets event reference that lists six webinar events: `webinar.created`, `webinar.updated`, `webinar.deleted`, `webinar.started`, `webinar.ended` and `webinar.registration_created`. The first five are listed by name only, with no description or sample payload. `webinar.registration_created` is the one that gets both: it is triggered when someone registers for a webinar, and its example shows the registrant's details. All six names share the `webinar.` prefix, which sets them apart from the `meeting.`, `recording.` and `user.` events.